# CLI and Console compared: the Dreaming steps in "Agents that remember"

The "Agents that remember" workshop in anthropics/cwc-workshops (Code with Claude 2026, unmaintained sample code) gives most Dreaming steps for Claude Managed Agents in two forms, the preview `ant` CLI and the Console. A dream is a batch job that turns a memory store and past transcripts into a new memory store.

**Starting and watching.** The CLI uses `ant beta:dreams create`. In the Console, you open `https://platform.claude.com/workspaces/<workspace>/dreams`, press **Dream** and paste comma-separated session IDs, such as the output of `echo "$HIST1,$HIST2,$HIST3,$SES_C,$SES_D"`. For live progress the workshop shows only the Console route, which is that same Dreams page.

**Locating the output.** On the command line, the new store's ID comes from the dream's `outputs` array, where `$DREAM` is the dream's ID:

```bash
MEM_OUT=$(ant beta:dreams retrieve --dream-id "$DREAM" --format json \
 | jq -r '.outputs[] | select(.type=="memory_store") | .memory_store_id')
ant beta:memory-stores:memories list --memory-store-id "$MEM_OUT"
```

Console users follow the link in the dream detail.

**Using the output.** The CLI route creates a session with the new store as its resource:

```bash
SES_E=$(ant beta:sessions create --agent "$AGENT" --environment-id "$ENV" \
  --title "Post-dreaming recall" \
  --resource "{\"type\":\"memory_store\",\"memory_store_id\":\"$MEM_OUT\"}" \
  --format json | jq -r .id)
```

A `user.message` event then goes out through `ant beta:sessions:events send`, and `ant beta:sessions:events stream --session-id "$SES_E" --max-items -1 --format pretty` tails the replies. In the Console, you create a session and attach the new store as its memory resource.

**Retiring the old store.** This step is optional. With the original store's ID in `$MEM`, run `ant beta:memory-stores archive --memory-store-id "$MEM"`. The Console equivalent is the Archive choice in the store's three-dots menu under **Memory Stores**.